The SDK Architecture Pattern guide for Video SDK React Native, part of the partner-built Zoom plugin for Claude in Anthropic's knowledge-work-plugins GitHub repository, gives a four-step pattern for using the wrapper:

1. Resolve the helper from context.
2. Call the helper API.
3. Handle the event callback.
4. Update the UI or store.

The helpers in the first step are the wrapper's modules, such as audio, chat or recording, which `useZoom()` or the handler exposes.